**Q: The Zoom toolbar is cut off at the edge of the screen in my Next app. How do I get it back?**

For a toolbar that falls off screen in the Zoom Meeting SDK's Client View (the full-page web UI), the Zoom plugin's `build-zoom-meeting-sdk-app` skill in anthropics/knowledge-work-plugins scales the Zoom UI down. It styles `#zmmtg-root` as `position: fixed` at `100vw` by `100vh`, with `transform: scale(0.95)` and `transform-origin: top center`, all marked `!important`. The skill calls `z-index: 9999` critical for single-page apps such as React or Next, so that Zoom's UI isn't hidden behind your app shell or overlays.

```css
#zmmtg-root {
  position: fixed !important;
  top: 0 !important;
  left: 0 !important;
  right: 0 !important;
  bottom: 0 !important;
  width: 100vw !important;
  height: 100vh !important;
  z-index: 9999 !important;
  transform: scale(0.95) !important;
  transform-origin: top center !important;
}
```